A developer who wants VS Code to flag type mistakes in Claude API code before running it can change one setting: give `python.analysis.typeCheckingMode` the value `basic`. The Anthropic Python SDK supplies types on each side of a call. What you send as nested parameters is described with TypedDicts, and what you receive is a Pydantic model. These same types provide in-editor documentation and auto-complete.